When Claude Code forwards a dialog to a remote client, for example a Remote Control or SDK host, the dialog has a time limit for an answer. The approval dialog for a held cross-session message runs under the same limit. To change that limit, set `dialogExpiry` in Claude Code's settings, which needs v2.1.224 or later. Changing it has no effect on permission prompts or on `AskUserQuestion` questions, because those follow separate flows of their own.